Descrybe Legal Engine is a plugin listed in the Claude marketplace at claude.com/marketplace/plugins/descrybe. Its listing carries the tagline "Ground your work in clean, structured U.S. primary law." The listing describes the Descrybe Connector, which gives Claude access to legal research tools for working with primary law. Those tools cover tasks such as searching cases, searching statutes and regulations, and verifying quoted language against known cases.